**Two drafts in `daily-production-report` that need a human**

The `daily-production-report` skill in the Claude for Manufacturing plugin names two outputs as drafts requiring a human, not actions. One is the reschedule proposal, drafted for the scheduler to accept or reject. The other is any breakdown diagnosis carried into the report, which keeps its advisory label unless its contract says a technician confirmed it. A reschedule, a reserved capacity or a root cause is never presented in the report as already approved.